Fixing a typo in an old user message looks harmless, but in the Claude API it can produce a 400 error. The thinking blocks following that message are invalidated by the edit, and the error can occur when the request returns them to the API. Rewording the system prompt or altering the tools carries the same risk. New instructions or tool changes delivered in an appended message avoid it. This behavior applies to Claude models with preserved thinking.